Four conditions leave the Compliance API with no remote session transcript to return: the session sits in an organization outside the reach of your key, it has not left the `pending` state, it was deleted, or it never existed. Remote sessions are the ones Claude Enterprise users run in the cloud, and their transcripts come from `/v1/compliance/apps/sessions/remote/{session_id}/messages`. An export script that walks a list of session IDs should expect one shared status code for all of these cases, which is `404 Not Found`.